# Reading One Claude API Call Argument by Argument: The One-Hour Cache

The request below, written for the Claude API Python SDK, uses manual prompt caching to keep a long system prompt cached for an hour.

```python
import anthropic

client = anthropic.Anthropic()

response = client.messages.create(
    model="claude-opus-5-6",
    max_tokens=16000,
    system=[{
        "type": "text",
        "text": "You are an expert on this large document...",
        "cache_control": {"type": "ephemeral", "ttl": "1h"}
    }],
    messages=[{"role": "user", "content": "Summarize the key points"}]
)
```

**`model` and `max_tokens`** are the usual arguments and say nothing about caching.

**`system=[{...}]`** is a list containing a single text block. The parameter would also accept a plain string, which is the shape commonly paired with automatic caching. Here the list is deliberate, because a block is an object that can hold its own `cache_control` key.

**`"cache_control"` inside the block** is what makes this manual caching. The developer points at a specific piece of content. That style is meant for cases needing fine-grained control over particular blocks. When no such control is needed, the recommended alternative is a top-level `cache_control` argument, which spares the work of annotating blocks one at a time.

**`"type": "ephemeral"`** keeps this value whichever lifetime is chosen. The longer duration does not come from a different type name.

**`"ttl": "1h"`** sets the time-to-live, meaning how long the cache entry lasts. The key is optional. Deleting it leaves `{"type": "ephemeral"}`, which gives the default of 5 minutes. The one-hour value is written as the string `"1h"`.

**`messages`** carries the user's request as an ordinary string. It comes with no marker of its own in this call.